**Q: Where does the S&P Global tear sheet deal with the fact that the company we might buy competes with us?**

That belongs in the Competitive Displacement bucket of Strategic Fit Analysis. In the Corporate Development (Corp Dev) tear sheet from S&P Global's tear-sheet skill, this bucket asks whether the target is a competitor, or whether acquiring it removes a competitor from the market. The skill directs Claude to name the target's key competitors and to explain how the competitive landscape would change after the acquisition. Competitive Displacement sits alongside two other buckets, Customer Overlap and Technology / Product Complement, and like them it is meant to be 2-3 sentences of analytical reasoning.